Values like `Financial_Skill` or `claude-helper` are not valid identifiers in the frontmatter of a custom Agent Skill uploaded to Claude Platform. The first uses uppercase letters and an underscore, and the second contains a reserved word (`claude` and `anthropic` are both reserved). A value such as `financial-skill` fits: lowercase letters, numbers and hyphens only, free of XML tags, and within 64 characters. These constraints govern the `name` field in the YAML frontmatter of `SKILL.md`.